**Reporting "still running" from a tool function in the Claude SDK**

A developer with a long job may want the tool function to tell Claude that the work is in progress and isn't finished. The beta tool runner in Anthropic's SDKs gives a function no way to return that kind of result. The pattern belongs to the Messages API's async tools feature, which also has a wait tool that Claude can call. Because the runner lacks support for async tools, such a call is answered with its unknown-tool error, for example `Error: Tool 'wait' not found`. Using the feature means writing the agentic loop manually.